**Q: As an SRE I'm curious about the Kubernetes outage story from Anthropic. Claude Code diagnosed it by reading the cluster's source code, right?**

No, the team gave it dashboard screenshots. Anthropic's July 24, 2025 article "How Anthropic teams use Claude Code" described an incident in which Kubernetes clusters stopped scheduling pods. The Data Infrastructure team fed Claude Code screenshots of their dashboards, and Claude guided them menu-by-menu through Google Cloud's UI until they found the cause: pod IP address exhaustion. Claude then supplied the exact commands to create a new IP pool and add it to the cluster. Anthropic said this saved the team 20 minutes during the system outage.